Priya leads a small engineering team at an advisory firm. Her bankers want to build pitch decks on the desktop, and her team wants the same workflow running behind its own engine. She wonders whether that means maintaining two versions of the prompt.

It does not. In Anthropic's GitHub repository anthropics/financial-services (Claude for Financial Services), an agent is a self-contained plugin that owns a workflow end to end. It consists of a system prompt plus the skills it uses, where skills are the domain methods Claude draws on. Each agent lives in its own folder:

```
plugins/agent-plugins/<slug>/
plugins/agent-plugins/pitch-agent/
```

The second line is the Pitch Agent's folder. Claude Cowork references that directory, and so does the Managed Agent wrapper used for headless deployment. Priya's bankers and her workflow engine therefore work from the same system prompt and the same skills.